**Timeline of a 12-week bar plan in the claude-for-legal study-plan template**

The study-plan skill, part of the Law Student plugin in Anthropic's claude-for-legal repository, includes a sample plan created on 2026-05-08 for an exam on 2026-07-28. The skill measures weeks-to-exam from the current date; 4 or more weeks means normal mode, and fewer than 4 means cram mode. With `weeks_to_exam: 12`, this sample is a normal-mode plan, divided into three phases. In `study-plan.yaml` each phase has a `name`, `start`, `end` and `focus`:

```yaml
phases:
  - name: learning
    start: 2026-05-08
    end: 2026-06-20
    focus: outlining, flashcards, introductory MBE
  - name: drilling
    start: 2026-06-21
    end: 2026-07-18
    focus: MBE volume, essay practice, simulated conditions
  - name: review
    start: 2026-07-19
    end: 2026-07-27
    focus: weak-subtopic review, full practice exams
```

**May 8 to June 20: learning.** The skill's guideline for this phase is the first ~60% of the time. The student takes one subject per ~3-5 days, mixing outlining and reading with flashcards and a few MBE or essay questions on fresh material.

**June 21 to July 18: drilling.** The guideline is the next ~30%. MBE volume and essay practice increase, conditions are simulated, and all subjects rotate.

**July 19 to July 27: review.** The guideline is the last ~10%. Strong areas get light review, full practice exams are scheduled, and attention goes to the weakest subtopics found in `session_history`.

That list begins as `session_history: []`, and the bar-prep, flashcards, drill and irac skills add to it as sessions complete. Elsewhere in the file, subjects record `priority`, `weekly_hours` and `methods`, and scheduled sessions record `subject`, `method`, `duration_min` and, for MBE work, `n_questions`.